**Two engineers read a mixed effort curve**

Priya and Tomas had replayed their data-analysis assistant's sample requests on the Claude API at each effort level, the setting that scales thinking and tool-call depth on models that expose it. Most tasks passed at every level, and a handful passed only at the higher one.

**Tomas:** So the curve is mixed. Do we pay the higher rate for everything?

**Priya:** No. For the chat side, we can run ordinary user turns at the lower setting and lift effort just for the turns that require it. The per-message form of effort does that and preserves the cached prefix, where the form is accepted.

**Tomas:** Who says a turn requires it?

**Priya:** Something has to. When the user clicks "build a forecast", the application already knows the task type. For free-form questions we would need a classifier, and both its cost and its wrong calls go into the total. We validate the whole arrangement on the eval, the same as any other tradeoff.

**Tomas:** And the nightly query-generation jobs?

**Priya:** Those have a validator, so we don't need to predict difficulty. With a usable failure signal, such as tests, a checker or a validator, everything runs at a low setting and only the failures run again at a higher one.

**Tomas:** Does accuracy hold?

**Priya:** In Anthropic's coding runs the pass rate matched, or slightly beat, running everything at the higher setting. The bill was a little over half, counting the cheap attempts that failed. Our own numbers have to come from our eval.

**Tomas:** Can I present it as a quality improvement?

**Priya:** Present it as a saving. Include what the validator costs, and note that a job failing its first try takes double the wall-clock time.